**Q: Why would a skill I installed through legal-builder-hub mark every citation as unverified?**

That is what happens when no research tool is connected. The cold-start-interview skill of the legal-builder-hub plugin, in Anthropic's GitHub repository anthropics/claude-for-legal, tells Claude to advise connecting a research tool before the first installed skill that cites authority, if one of the installed plugins needs it. Its warning reads: "Without one, skills will flag every citation as unverified." How you connect the tool depends on where you work. In Cowork, go to Settings → Connectors. In Claude Code, authorize the tool when a skill prompts you.